**Checking the consequences of a date shift**

When roadmap dates shift, work that depends on the moved item can be affected and some items can land beyond a hard deadline. Claude is told to identify those downstream impacts and to flag anything pushed past such a deadline. It also asks for the cause, for example a scope change, a dependency slip or a resource constraint. Anthropic's Product Management plugin puts these instructions in the move-timeline operation of its roadmap-update skill.